**Sizing a request that uses async tools**

Estimating the size of an async tools request from your own message text alone misses content. The Claude API adds text to results, the wait tool (for waiting on running calls) takes tokens, and a call may still reach Claude after a compaction summary. All three are covered when the request is measured with token counting, which handles async tools under the rules that a Messages request follows.